`claude-opus-5-6` is the Claude API model ID for Claude Opus 5.6, which Anthropic names as the first model to use when summarizing legal documents. The reason given is that legal summaries must be accurate. The recommendation comes with one alternative: when the documents are large enough, or numerous enough, that cost becomes a concern, a smaller model such as Claude Haiku 5.5 is worth trying.